Everything went into one long paragraph when a tea importer's developer first briefed an agent: what to write, mixed with how it would be judged. Claude Managed Agents keeps those apart in the `user.define_outcome` event, which starts a session aimed at one checkable deliverable.

The `description` field says what to produce. The `rubric` field holds the grading criteria as an object of the form `{"type": "text", "content": <string>}`. The Python SDK sends the event through `client.beta.sessions.events.send`:

```python
RUBRIC = """- Every claim cites a source URL
- Includes a summary table with one row per competitor
"""

client.beta.sessions.events.send(
    session_id=session.id,
    events=[{
        "type": "user.define_outcome",
        "description": "Write a competitor-pricing report as report.md",
        "rubric": {"type": "text", "content": RUBRIC},
    }],
)
```

The harness grades each iteration against the rubric, and the agent revises until it passes. This event takes the place of `user.message` as the kickoff; the two are never sent together.